**Self-hosted Claude Managed Agents: requesting or using access**

Self-hosted Claude Managed Agents is something you request access to, and the request goes to your Anthropic account team. People who belong to a Claude Console organization that has already been granted access take a different path: they sign in to the Claude Console at https://platform.claude.com and switch to that organization.